**My error handler treats a missing beta header as a 400, like any malformed request. Does that hold for organization webhooks?**

It doesn't. Organization webhooks are a beta feature of the Claude API, managed through the Admin API under `/v1/organizations/webhooks`, and a request there without the beta header comes back as a `404`. Code that waits for a `400` will misread the failure as a missing resource.

The header belongs on every request, whether you list, create, get, update, delete, or replace a signing secret:

```http
GET /v1/organizations/webhooks
anthropic-beta: webhooks-2026-10-07
```

Anthropic's SDK and CLI add this header for you, so it needs attention mainly when you build the HTTP request yourself.